**Letting a Terraform-managed agent delegate to itself or to another agent**

To have a Claude Managed Agents agent hand work to copies of itself, add the entry `{ self = {} }` to its `predefined_agents` list in the Anthropic Terraform provider. Pointing at a different agent takes another form, an `agent` object that holds the target's `id` and `version`. That form works in both the `subagents` list and the `workflows` list, which sit in the `multiagent_20261001` object of the agent's `multiagent` argument.

```hcl
subagents = { enabled = { predefined_agents = [{ self = {} }] } }

workflows = {
  enabled = {
    predefined_agents = [
      { agent = { id = anthropic_beta_agent.researcher.id, version = anthropic_beta_agent.researcher.version } },
    ]
  }
}
```